Two search algorithms released together, sharing the date `20251119`, make up the Claude API's tool search server tool. One uses regex and has the `type` `tool_search_tool_regex_20251119`; the other uses BM25 and has the `type` `tool_search_tool_bm25_20251119`. They are variants, not successive versions, and neither replaces the other. Writing either string without its date, as `tool_search_tool_regex` or `tool_search_tool_bm25`, produces an alias for the latest dated version.